`undefined: aws` is what the Go compiler prints when a developer of a ferry-timetable notifier tries to configure Claude access with the Amazon Bedrock token she was handed. She imported only Anthropic's packages.

A request with a bearer token (used in place of AWS credentials) through the Anthropic Go SDK draws on three packages: the SDK, its `bedrock` subpackage and the AWS SDK's `aws` package, which supplies `aws.Config`.

```go
import (
	"context"
	"fmt"

	"github.com/anthropics/anthropic-sdk-go"
	"github.com/anthropics/anthropic-sdk-go/bedrock"
	"github.com/aws/aws-sdk-go-v2/aws"
)
// ...
	cfg := aws.Config{
		Region:                  "us-west-2",
		BearerAuthTokenProvider: bedrock.NewStaticBearerTokenProvider("your-bearer-token"),
	}
	client := anthropic.NewClient(
		bedrock.WithConfig(cfg),
	)

	message, err := client.Messages.New(context.TODO(), anthropic.MessageNewParams{
		Model:     "us.anthropic.claude-opus-4-6-v1",
		MaxTokens: 1024,
		Messages: []anthropic.MessageParam{
			anthropic.NewUserMessage(anthropic.NewTextBlock("Hello!")),
		},
	})
	if err != nil {
		panic(err)
	}
	fmt.Println(message.Content[0].Text)
```

`client.Messages.New` sends the request to `bedrock-runtime`, and the reply text is in `message.Content[0].Text`. Claude Opus 4.6 is among the models numbered 4.6 or lower, which can return a 400 error on Bedrock for API version `2026-10-21`, so she pins the last major SDK version before it.